In Anthropic's Python content moderation examples, `moderate_message(message, unsafe_categories)` represents the binary approach. Its prompt asks Claude for a Boolean `"violation"` and, when there is a violation, for the violated `"categories"` and an `"explanation"` of why the message is unsafe. After parsing the JSON reply into `assessment`, the function falls back to `[]` and `None` for a message that violates nothing:

```python
contains_violation = assessment["violation"]

violated_categories = assessment.get("categories", []) if contains_violation else []
explanation = assessment.get("explanation") if contains_violation else None

return contains_violation, violated_categories, explanation
```